## Decision guide: choosing and maintaining a Claude Code Homebrew cask

On macOS, Homebrew distributes Claude Code as two casks (Homebrew's installable packages), `claude-code` and `claude-code@latest`. Work through these questions to pick one or to clear an error.

**Do you need the newest release?**

- No: install `claude-code`. It tracks the stable channel and typically trails the latest release by about one week.
- Yes: run `brew install --cask claude-code@latest`.

**Did Homebrew say the cask doesn't exist?**

`Error: Cask 'claude-code' is unavailable: No Cask with this name exists` appears when your local copy of the Homebrew cask index is older than the cask's publication. Refresh the index, then install:

```bash
brew update
brew install --cask claude-code
```

**Did you get an older version than you expected?**

A stale index is usually responsible for this too, so run `brew update`. Also consider which cask you chose, since a gap of roughly a week is typical for `claude-code`.

**Did an upgrade report that the cask isn't installed?**

`brew upgrade --cask claude-code@latest` prints `Error: Cask 'claude-code@latest' is not installed.` when that cask isn't the one on your machine. Find out what you have:

```bash
brew list --cask | grep claude-code
```

| Output | Action |
| :- | :- |
| `claude-code` | Upgrade `claude-code` |
| `claude-code@latest` | Upgrade `claude-code@latest` |
| Nothing | Neither cask is installed |

Unlike a native install, a Homebrew install of Claude Code doesn't update itself by default.